**Q: We have `autoModeEnabled` set to `false` and everyone works in Manual mode, so Claude Desktop never sends shell commands off for review. Correct? We're on Claude Models on Google Cloud (Anthropic managed).**

Not in Claude Desktop 19.39161.1 or later. In those versions, a session in the Claude tab in **Manual** mode asks your inference provider to review Claude's shell commands and the sub-agents that Claude starts. This happens even where `autoModeEnabled` is `false`.

The review also covers the runs of a scheduled task and any chat where advanced file analysis is on. No Claude Desktop setting turns it off. Your inference provider here is Claude Models on Google Cloud (Anthropic managed), which Anthropic operates.